An administrator deciding which IAM role to grant for Claude access on Google's managed offering should check one thing: does the role carry the permission `aiplatform.endpoints.predict`? Claude Models on Google Cloud (Google managed), run by Google as part of Agent Platform, requires it for the calling identity. One role that meets this requirement is Agent Platform User, whose ID is `roles/aiplatform.user`.